**Giving quiet workflow agents more time**

Agents whose work keeps them silent for long stretches can be given longer before Claude Code ends their attempt as stalled. For all agents at once, including subagents that run outside dynamic workflows, the control is `CLAUDE_ASYNC_AGENT_STALL_TIMEOUT_MS`. For a single agent in a workflow's JavaScript script, add a millisecond value to its call. Thirty minutes is 1800000 milliseconds, passed as the `stallMs` option:

```javascript
agent(prompt, { stallMs: 1800000 })
```